`https://<uuid>.tokens.sts.global.api.aws` is the form of an AWS account's STS issuer URL, and the actual value is unique to each account. In Workload Identity Federation (WIF) for the Claude API, this URL is what gets registered as the federation issuer, the Anthropic resource that describes where tokens come from. The AWS console displays it in the **Get Token Issuer URL** field on **IAM > Account settings**, once outbound web identity federation has been enabled for the account.